Claude API version `2026-10-21` rejects two placements of content blocks with a 400 validation error. The first is a `document` block placed directly in an `assistant` message. The second is a `text` block with non-empty `citations` inside a `user` message. When a request on this version returns 400 `invalid_request_error`, check the `messages` array for either pattern.